**Q: A coworker mentioned something called Context7 for getting current docs into an AI coding tool. Is that something I can use with Claude, and where would I find it?**

Yes. Context7 has a listing in the Claude marketplace at claude.com/marketplace/plugins/context7-connector. The tagline on that page describes it as "Up-to-date docs for LLMs and AI code editors," where LLM stands for large language model. To use it with Claude, go to the listing and choose "Add to Claude," a link that opens in a new tab.